Every night, an online bookstore regenerates thousands of product blurbs, and the job is sized to use nearly all the token throughput that Claude Opus 5.5 allows the store. The developer wants to point the job at Claude Fable 5.2 and assumes that the same ceiling will come along.

That assumption doesn't hold on Claude Platform. Claude Fable 5.2 (`claude-fable-5-2`) has a rate limit that is separate from the one for Claude Opus 5.5 (`claude-opus-5-5`), and its token limits are lower at each tier. Staying in the same tier therefore gives the job less room after the switch, and a workload that only just fit on Claude Opus 5.5 may not fit on Claude Fable 5.2. Check the rate limits for Claude Fable 5.2 before moving production traffic, and compare them with what the nightly job actually consumes.